**GoPlus AgentGuard MCP tool names: what's the full list?**

The Claude plugin marketplace listing for GoPlus AgentGuard, an AI-agent security framework, shows seven MCP (Model Context Protocol) tools:

```
skill_scanner_scan
registry_lookup
registry_attest
registry_revoke
registry_list
action_scanner_decide
action_scanner_simulate_web3
```

They fall into three groups by prefix. One tool begins with `skill_scanner_`, four begin with `registry_`, and two begin with `action_scanner_`. The listing describes the plugin's tools as serving four jobs: scanning skills, looking up and managing a trust registry, evaluating runtime actions against policy, and simulating Web3 transactions.